When the skills and plugins shared with an RBAC group are revoked in bulk within one organization, the Claude Compliance API logs the event in the feed at `GET /v1/compliance/activities`. If three skills and two plugins lose their share with the group, `revoked_count` is 5, because it adds the size of the optional `skill_ids` array to the size of the optional `plugin_ids` array. Those arrays carry tagged IDs. The activity type to look for is `group_skill_shares_revoked`.